Daniel maintains the onboarding wiki for an engineering team at a logistics firm. The page on building agents with Anthropic's SDK tells new hires to "look around the Claude Code docs," and several of them have said they weren't sure where the SDK material actually sits. He wants to give a precise pointer.

The product to name is the Claude Agent SDK, formerly called the Claude Code SDK. Its documentation was reorganized along with the rename. It still lives within the Claude Code docs, but it now has a dedicated Agent SDK section there. Daniel can update the wiki to say: open the Claude Code docs and go to the Agent SDK section. While editing, he also replaces the old product name and lists the current packages, `@anthropic-ai/claude-agent-sdk` for TypeScript/JavaScript and `claude-agent-sdk` for Python.